# Troubleshooting: HTTP 400 from `GET /v1/organizations/spend_limits`

**Symptom.** A call to List Spend Limits, the Claude API endpoint that lists an organization's spend limits, comes back with status 400.

**Look at the error code first.** The endpoint reports its own error code in the response body at `error.details.error_code`. That code is `organization_type_not_supported`, returned with HTTP status 400. The general HTTP errors that any method can return remain possible as well.

**Check the `workspace_id` parameter.** This optional filter narrows the list to limits whose `scope.workspace_id` equals the given `wrkspc_...` ID. Only Claude Console organizations can use it. If the request comes from another kind of organization, such as Claude Enterprise, the result is a 400 error, and the fix is to drop the parameter.

**Check each `scope_type[]` value.** The filter accepts seven values:

- `organization`
- `organization_service`
- `rbac_group`
- `seat_tier`
- `usage_tier`
- `user`
- `workspace`

Being on that list is not enough. A scope type that doesn't apply to the calling organization gets a 400 error. The array also holds at most 100 items. Leaving `scope_type[]` out returns all limits, which is a quick way to test whether this filter caused the failure.

**Confirm the prerequisites.** Because the endpoint is in beta, every request must send `spend-limit-reads-2026-09-26` in the `anthropic-beta` header. For a Claude Console organization, listing limits is also in an early access preview, with access requested through the Anthropic account team.